**Does the per-role message split force edits if you build messages with helpers? (Claude API, Java and Go)**

Often it doesn't. The Java SDK v3 and Go SDK v2, which send API version `2026-10-21`, turned `MessageParam` into a union of role types but kept these helpers working as before.

- Go v2: `NewUserMessage`, `NewAssistantMessage`, and `NewBetaUserMessage`, along with `ToParam` on both `Message` and `BetaMessage`.
- Java v3: `addUserMessage`, `addAssistantMessage`, and `addSystemMessage` when the argument is a `String`; `addMessage` when it is a `Message` or a `MessageParam`; and `Message.toParam()`.

Note the Java condition on argument types, because the Java methods that take lists of content blocks were renamed in v3.